On his laptop, a hobbyist is building a Go program that writes chess game commentary with Claude. His API key sits in a string at the top of the main file, and he blanks it out by hand before every commit.

That ritual is unnecessary with the Claude API Go SDK. Creating the client with no arguments makes it resolve credentials from the environment:

```go
client := anthropic.NewClient()
```

It can use the `ANTHROPIC_API_KEY` variable, or the `ANTHROPIC_AUTH_TOKEN` variable, or a profile created with `ant auth login`. He sets up one of those on his machine and deletes the string from the code. This no-argument form is the preferred one for local development, and an API key should not be hardcoded.